`Anthropic.Models.Beta.Sessions.Events` is the C# namespace for the event types of a Claude Managed Agents (beta) session, including `BetaManagedAgentsEventParams`, the type that outgoing events are passed as. One method, `events.Send`, accepts them. It takes the session ID and an `Events` collection, whether the event is a user message, a tool confirmation or a custom tool result.

```csharp
using Anthropic.Models.Beta.Sessions.Events;

var events = client.Beta.Sessions.Events;
Task Send(BetaManagedAgentsEventParams e) => events.Send(session.ID, new() { Events = [e] });
```